Three fields in the `authorization_basis` object of a `ccr_agent_proxy_credential_created` activity (Compliance API) name the Slack location to which the Claude Code credential's agent proxy profile is bound. `slack_channel_id` is the channel, `slack_team_id` is the workspace, and `slack_enterprise_id` is the Enterprise Grid organization containing that workspace. The last one is empty when the workspace does not belong to an Enterprise Grid organization. An abridged object:

```json
"authorization_basis": {
  "slack_channel_id": "C01ABC...",
  "slack_team_id": "T01ABC...",
  "slack_enterprise_id": "E01ABC..."
}
```